**Q: Is a system prompt mandatory on a Claude Managed Agents agent? Also, is there somewhere to tag an agent with my own bookkeeping info?**

It isn't mandatory. An agent configuration in Claude Managed Agents (beta) requires two fields: `name`, a human-readable label, and `model`, the Claude model that powers the agent. The system prompt lives in `system`, one of seven other fields. The remaining six are `tools`, `mcp_servers`, `skills`, `multiagent`, `description`, and `metadata`.

For bookkeeping, use `metadata`, which holds arbitrary key-value pairs for your own tracking. If what you want to record is a plain account of what the agent does, `description` is the field meant for that.